Either side of a Model Context Protocol (MCP) connection could in principle pick the identifier used to query a task's state and results. The Tasks proposal gave that job to the client: the client creates the task ID itself instead of receiving one chosen by the server. This decision belongs to SEP-1686, dated 2025-10-20, which now serves as the historical record of the experimental tasks feature in the `2025-11-25` specification. For authoritative requirements, implementers should consult the current MCP specification and its changelog, since SEP-1686 describes the design as it was accepted.